Some PDF forms have fillable fields and others do not, so an Agent Skill that fills forms needs to find out which kind it has before continuing. Anthropic's PDF Skill example settles this with a script: Claude is told to run `python scripts/check_fillable_fields <file.pdf>` first. If the PDF has fillable form fields, the "Fillable fields" instructions apply, and they call for `python scripts/extract_form_field_info.py <input.pdf> <fields.json>`. Otherwise the "Non-fillable fields" instructions apply. Both commands are run from the directory of the bundled file that contains this branching logic, `forms.md`.